**Easily confused: three pairs of Claude API features**

**Tool search tool and programmatic tool calling.** Both launched in beta on November 24, 2025, and neither required a beta header as of February 17, 2026. The tool search tool addresses the size of a tool catalog: Claude discovers tools dynamically and loads them on demand. Programmatic tool calling addresses how calls are made: Claude invokes tools from within code execution, which lowers latency and token usage in multi-tool workflows.

**Client-side compaction and the compaction API.** Each summarizes context, and they differ in where the work happens. Client-side compaction arrived in the Python and TypeScript SDKs on November 24, 2025, automatically managing conversation context for code that uses `tool_runner`. The compaction API summarizes on the server. It launched in beta on February 5, 2026 on Claude Opus 4.6, for effectively infinite conversations.

**Compaction and the 1M token context window.** Compaction condenses a conversation, whereas the larger window lets a request hold more tokens. On February 5, 2026 the 1M window became available in beta for Claude Opus 4.6, in addition to Claude Sonnet 4.5 and Claude Sonnet 4, with long context pricing for requests over 200k input tokens. Claude Sonnet 4.6 had it in beta at its February 17, 2026 launch. The window left beta for Claude Opus 4.6 and Claude Sonnet 4.6 on March 13, 2026 at standard pricing, and the beta for Claude Sonnet 4.5 and Claude Sonnet 4 was scheduled to end on April 30, 2026.